Priyanka maintains a small connector that lets an assistant look up records in her library's catalogue. A volunteer sent her a patch that fetches data by hanging `.then()` off the request, and she wonders whether to accept that style.

Her project is an MCP server built on v1 of `@modelcontextprotocol/sdk`, so the Node/TypeScript MCP Server Implementation Guide in the mcp-builder skill of Anthropic's anthropics/skills repository applies. That guide is meant only for projects already on v1. It says to always use async/await for network requests and I/O operations, and it calls promise chains harder to read and maintain.

```typescript
// Good: Async network request
async function fetchData(resourceId: string): Promise<ResourceData> {
  const response = await axios.get(`${API_URL}/resource/${resourceId}`);
  return response.data;
}

// Bad: Promise chains
function fetchData(resourceId: string): Promise<ResourceData> {
  return axios.get(`${API_URL}/resource/${resourceId}`)
    .then(response => response.data);
}
```

She asks the volunteer to rewrite the function in the first form.